**Checking a control's real setting in code**

*I was going to regex `current_value` and `desired_state` from Security posture and compare them. Better way?*

Yes. Both fields are English display text that can be reworded, so don't parse them. Each Compliance API Security posture control has a `setting_name`, which is the `name` of the entry that it reads in the organization's effective settings. Look it up there, for the same organization. In Python, where `settings_by_name` is a dict you built from those entries:

```python
name = control["setting_name"]
entry = settings_by_name.get(name) if name is not None else None
```

Three cases need handling. `setting_name` is `null` when the control reads no such entry, the lookup can find nothing, and two controls can share one `setting_name`.